**Top-level `search_result` content**

Top-level search means putting `search_result` blocks (a source, a title and citable text) straight into a user message of a Claude Messages API request, with no tool call involved. Three situations suit it: the results have already been fetched, several results are to be processed at once, or a developer wants to test citation behavior against known content. Real-time searches are better served by returning the blocks from a custom tool. Top-level placement is not available in Managed Agents, which accepts search results only in tool results.